**Q: Am I right that the Frontify plugin for Claude has tools for review tasks and for comments on assets?**

A: Yes, both appear among the Frontify plugin's tools in the Claude marketplace. The workflow tools on the list include `frontify_create_workflow_task`, `frontify_delete_workflow_task` and `frontify_add_workflow_checklist_item`, whose names refer to creating a task, deleting a task and adding a checklist item. For comments, the list includes `frontify_create_asset_comment` and `frontify_get_asset_comments`, one named for creating a comment on an asset and the other for retrieving an asset's comments. The listing's description also says that users of the plugin can route assets straight through review workflows.